`DefaultAnthropicFoundryCredentials.FromEnv()` is one of two ways to give credentials to the Microsoft Foundry client in the Anthropic C# SDK, the other being explicit credentials. The client is `AnthropicFoundryClient`, and a C# project gets it from `Anthropic.Foundry`, the NuGet package through which the SDK supports Claude on Foundry. That package is separate from the main `Anthropic` package.